**Deciding whether download locations are reported**

Whether the browser toolset's state report reveals where a download was saved depends partly on a setting and partly on the file's location. A file outside the download directory never has its `path` reported, whatever you configure. A file inside it has its `path` reported only when you opt in. The opt-in is `expose_download_paths=True` on `BetaLocalFilePolicy` in the Python SDK, or `exposeDownloadPaths: true` on `BetaNodeFilePolicy` in the TypeScript SDK. The toolset is in beta in both languages.